**Q: The error from Claude says the request to our key management service "was blocked by its network access controls." Is something wrong with the key?**

Not necessarily. That text belongs to `cmek_key_network_blocked`, a 400 error for customer-managed encryption keys (CMEK), and the key itself might be healthy. What stopped the request is a network control in front of it, such as a KMS firewall or an IP allowlist.

Update the network rules of your key management service so they allow requests from Anthropic's published IP addresses. If you've checked those rules and the configuration already looks correct, contact Anthropic support.